atlasFindings, a Claude marketplace plugin for eSentire Atlas, includes four tools whose names refer to organizations or customers:

```
find_org_list
get_organization
get_organization_tree
verify_child_customer
```

The first three are named for organizations and the last for child customers. They sit among the plugin's 19 tools, beside those for tickets, findings and assets.